For a C# project that tracks dependency licenses during the upgrade to Claude API version `2026-10-21`, version 1.0.0 marks the point where six Claude packages become Apache 2.0 instead of MIT. Each package changes in its own release of that number. The six are `Anthropic.Aws`, `Anthropic.Bedrock`, `Anthropic.Foundry`, `Anthropic.GoogleCloud`, `Anthropic.Mcp`, and `Anthropic.Vertex`.